**Q: Do I need to memorize some command syntax to use the Linear plugin in Claude Code?**

No. The Linear plugin's listing in the Claude plugin marketplace says to ask Claude to interact with your Linear workspace naturally, meaning in ordinary language. Linear is the issue tracker that the plugin connects to Claude Code. The listing suggests trying prompts like these:

- "create a Linear issue for this bug"
- "what are my assigned Linear issues?"
- "search Linear for authentication issues"

The first prompt files a new issue, the second asks which issues are assigned to you, and the third searches Linear by topic. The listing offers them as examples to try.